**`WebVideoSDK.default`**

`WebVideoSDK.default` is the export through which the CDN version of the Zoom Video SDK for web is reached. The CDN version is the one loaded with a script tag, for example from a file named `zoom-video-sdk.min.js`. The session join pattern example in the partner-built Zoom plugin (anthropics/knowledge-work-plugins) assigns this export to a constant named `ZoomVideo` and then calls `createClient()` on it.

```javascript
// CDN exports as WebVideoSDK.default
const ZoomVideo = WebVideoSDK.default;

const client = ZoomVideo.createClient();
```